Can the job be split into many independent parts, and do those parts overflow one context window? If so, having a frontier Claude model direct cheaper workers can save money: on work exceeding any context window, the cost was roughly half that of the frontier model alone, though the score was lower. If the job is a single dependent chain or fits in one context, planning, handing off and merging are overhead a lone model avoids. Every measured case of that kind favored the coordinator's model at lower effort over the orchestrator pattern.